Pre-migration testing for edited conversation content is necessary for some integrations only. It applies to self-built Claude API requests whose system prompt, tools, or history change mid-conversation, because Claude Fable 5.2 and Claude Mythos 5.2 reject a request that fails the prefix check with a 400 error. Run those tests before leaving Claude Fable 5.1 or Claude Mythos 5.1. Nothing changes for teams whose requests are built by Claude Managed Agents, the Claude Agent SDK, Claude Code, or claude.ai.